A verdict of `<is_correct>false</is_correct>` appeared in the recorded end-to-end evaluation of the Claude Cookbook's Retrieval Augmented Generation guide (July 2, 2024) when the pipeline's Generated Answer missed the key distinction made by the reference Correct Answer. Covering the same topic did not save it. In one case the judge, Claude 3.5 Sonnet, graded an answer on how the Claude 3-era Opus and Sonnet models handle missing information. The answer made other claims, about chain of thought and transparency, and left out the reference's central difference, so it was marked incorrect.